An AI impact assessment, or AIA, for a use case such as AI-powered resume screening can be drafted in a legal team's own house style. The process opens with intake questions, produces the assessment in house format, checks it for consistency with policy, and ends with mitigation conditions. Within the AI Governance Plugin (`ai-governance-legal`) of Anthropic's claude-for-legal GitHub repository, that sequence is run by the `aia-generation` command:

```
/ai-governance-legal:aia-generation "AI-powered resume screening for HR"
```